Investigating, triaging, and remediating security findings autonomously, across application security, enterprise and infrastructure, is the job of an AI-native platform built for autonomous defense with Claude as its analysis layer. The company behind that platform is Kai, a North American startup in the cybersecurity industry whose work appears in a case study on claude.com that lists AWS as its partner.